Deploying resources to Microsoft Azure, monitoring applications and managing Azure infrastructure can all be done directly from Claude Code, according to one listing in the Claude plugin marketplace. That claim comes from the listing's own description of its plugin, which it presents as a Microsoft Azure MCP integration. The plugin credited with bringing these three Azure tasks into Claude Code is named Azure Skills.